Users of a screenplay-feedback service paste a whole script and discuss it for dozens of turns, with the conversation cached. The founder is estimating costs and has penciled in a second charge for writing the cache whenever a declined turn moves to another model.

With client-side fallback, that line can be removed. This beta middleware in the Claude SDKs retries a refused Messages API request on the next model in the developer's list, and it redeems fallback credit automatically. Because of that credit, the cached conversation isn't billed as a second cache write on the fallback model. The app needs no extra code for this beyond setting the middleware on the client and calling the beta Messages methods. The estimate should still include the retry itself: each retry is a separate request at the fallback model's prices.